Steps 1 and 2 of the Claude Platform flow in which a vendor's end customers apply to Anthropic for zero data retention (ZDR) are one-time work: the vendor separates its traffic and accepts the Platform Zero Data Retention terms. Steps 3–6 recur for every end customer. They open with creating a user profile and sending an enrollment link, followed by checking for approval and moving the traffic.